**Asking for only the most severe incidents**

Dana, a site reliability engineer at an online ticket seller, wants her agent woken for top-severity outages only, with alerts sent to a web address she controls. She needs the exact request.

The MCP Events extension (SEP-3415, created 2026-10-05, status Final) covers this with a webhook subscription, created by `events/subscribe`:

```json
{
  "jsonrpc": "2.0",
  "method": "events/subscribe",
  "id": 2,
  "params": {
    "name": "incident.created",
    "arguments": { "severity": "P1" },
    "delivery": {
      "mode": "webhook",
      "url": "https://proxy.example.com/hooks/client123",
      "secret": "whsec_<base64-of-24-to-64-random-bytes>"
    },
    "cursor": null,
    "maxAgeMs": 300000,
    "ttlMs": 3600000
  }
}
```

`name` and `arguments` pick the event type and narrow it to P1. `delivery` gives the callback URL and the signing secret that the client supplies. `cursor: null` starts from now. `ttlMs` suggests a lifetime in milliseconds, one hour here. Omitting it accepts the server default, and `null` requests no expiry. The server's `refreshBefore` in the response is the lifetime actually granted.